Leading and trailing spaces around new instruction text are kept when a Claude Tag Bundle's instructions are replaced, as no trimming happens. Leaving the value out of the request preserves the current text. Clearing works with `null` or an empty string, but some clients omit `null` fields, which turns the clear into no change, so send the empty string. The field is `instructions` (C# and Go: `Instructions`) on Update Bundle in the Claude Tag API, a beta for Claude Enterprise organizations only.

```json
{"instructions": "Answer in short paragraphs."}
```